Ravi runs a small bakery and plans his weekly orders with Claude on the Free plan. When Claude Sonnet 4.6 vanished from the choices on his laptop, he tried the Claude Mobile app on his phone, then Claude Desktop, hoping one of them still offered it.

Changing devices won't bring it back. Sonnet 4.6 was removed from the model selector in both chat and Claude Cowork on the Free, Pro, Max, and Ultra plans, and that removal included Claude Desktop and Claude Mobile. As of December 8, 2026, people on those four plans could no longer select it in Claude. Anthropic recommends Claude Sonnet 5.5 instead, which Ravi can choose by clicking the model name beside the send button.